**Why a Claude API turn can pause, and how it continues**

Server-side tools such as code execution and web search run on Anthropic's infrastructure. When a request includes them, the Claude API runs its own sampling loop on the server, and that loop has an iteration limit. A response that reaches the limit comes back with `stop_reason: "pause_turn"`. The turn is unfinished at that point, and the application is expected to send another request so that the work can go on.

Continuing takes two steps. First, add the paused response to the conversation as a new assistant message, with its content exactly as received. Second, call the API again with the updated `messages`. In Python:

```python
messages.append({"role": "assistant", "content": response.content})
response = client.messages.create(
    model="claude-opus-5-6", max_tokens=16000, messages=messages, tools=tools
)
```

The server picks up from the point where it stopped. No prompt is needed to restart it, and a user message such as "Continue." should be left out. The API sees the `server_tool_use` block at the end of the assistant message and treats it as the signal to resume.

A single turn may pause more than once, and each paused response has to stay in `messages`. A later response can begin with the result of a tool call that was issued in an earlier response. If the earlier response was discarded, the conversation holds a result with no matching call, and the API rejects the request with a 400.